A validation dossier for designed protein binders has to say what its evidence cannot establish, for instance that controls do not show the designs bind. Claude is instructed to take the wording for such caveats from a prepared text and to reproduce it either verbatim or close to it. That text is the limits language in `references/honest-limits.md`, and the instruction comes from the reporting part of the binder-gauntlet skill in the anthropics/life-sciences repository.